**`events/stream` as a dedicated request in MCP Events**

`events/stream` is the long-lived request used for push delivery in the Model Context Protocol (MCP) Events extension, one per subscription. SEP-3415 (created 2026-10-05, Final) chose it over a `subscriptions/listen` filter, which is the route the Tasks extension takes by adding a `taskIds` field to deliver `notifications/tasks`. A dedicated request keeps each subscription's arguments, cursor, `maxAgeMs` (the time floor on replay), confirmation, gap signal, heartbeat cursor and termination error scoped to one JSON-RPC request. It also lets a client add or remove a subscription without reopening a stream that carries other notifications.